**If my script downloads a member's personal plugin archive, is there always a log entry for it?**

No. The Compliance API Activity Feed can record such downloads, but a record is not guaranteed, so a missing entry does not prove that no download took place.

The access itself is wide. In the Claude Enterprise Plugins API, any key with `read:plugins`, `read:org_audit` or `read:compliance_org_data` (the last while the Compliance API is on) can download the files of plugins in members' personal marketplaces, which are the plugin containers owned by individual members instead of the organization. The download goes through `GET /v1/organizations/plugins/{plugin_id}/versions/{version}/content`, and it includes files that claude.ai's admin settings do not show. All three read scopes share this ability, so choosing a different one does not remove it.